**A customer with several Claude organizations**

Someone whose Claude account belongs to more than one organization has a choice to make when linking your app, and the choice determines the payer: charges go to whichever organization they select. Organizations outside the signed-in account are not offered. If your app hasn't gone live yet, the same person has to set a spend cap for it too. In Claude Platform's Linked billing beta, the selection is made on the approval page at `auth.claude.com`.